**I shut down a teammate in my Claude Code agent team and got an error about a confirmation not being written. I assume it's still running?**

It isn't staying up. The message in question is:

```text
The confirmation could not be written to team-lead's inbox.
```

With this error the shutdown approval itself took effect, and the teammate exits. The one missing piece is the confirmation to the lead, which Claude Code couldn't write to the lead's mailbox file. That differs from a failed shutdown request, where the error says `nothing was sent` and the teammate never received the request. The failed write still has a cause, so check free disk space and make sure `~/.claude/teams` and the files under it are writable by your user.